Getting `claude-opus-5-6` to look at images from a C# console app fits in one `Program.cs`. The images are listed as `ImageBlockParam` entries, a `TextBlockParam` with the question comes after them, and together they form the content of a single user message. That message is sent through the Claude API C# SDK by awaiting `client.Messages.Create` on an `AnthropicClient`.

```csharp
using System;
using System.Collections.Generic;
using System.IO;
using System.Linq;
using Anthropic;
using Anthropic.Models.Messages;

AnthropicClient client = new();
string imageData = Convert.ToBase64String(File.ReadAllBytes("chart.png"));

var response = await client.Messages.Create(new MessageCreateParams
{
    Model = "claude-opus-5-6",
    MaxTokens = 1024,
    Messages =
    [
        new UserMessageParam
        {
            Content = new List<ContentBlockParam>
            {
                new ImageBlockParam { Source = new Base64ImageSource { Data = imageData, MediaType = MediaType.ImagePng } },
                new ImageBlockParam { Source = new UrlImageSource { Url = "https://example.com/chart.jpg" } },
                new TextBlockParam { Text = "What is in these images?" },
            },
        },
    ],
});

foreach (var text in response.Content.Select(b => b.Value).OfType<TextBlock>())
{
    Console.WriteLine(text.Text);
}
```